**The 200 response of List Events**

List Events, the Claude Managed Agents beta endpoint at `GET /v1/sessions/{session_id}/events`, answers a successful request with status 200 and a JSON object. Its `data` field is an array of session event objects, and its `next_page` field is a pagination cursor.

```json
{
  "data": [
    {
      "id": "sevt_011CZkZGPp1iBcp4kaQSihUm",
      "content": [{"text": "Where is my order #1234?", "type": "text"}],
      "type": "user.message",
      "processed_at": "2026-03-15T10:00:00Z"
    }
  ],
  "next_page": "page_MjAyNS0wNS0xNFQwMDowMDowMFo="
}
```

Each element of `data` has a `type` that tells which kind of event it is.